An air-gapped deployment of Claude Desktop on third-party (3P), installed with the offline installer, needs only one egress destination to run sessions: your inference provider. This holds once automatic updates are turned off with `disableAutoUpdates` set to `true` and the model catalog is turned off with `modelCatalogEnabled` set to `false` or mirrored with `modelCatalogUrl`. In Claude Desktop 19.28495.1 or later, the diagnostic report then doesn't test `downloads.claude.ai`.